**Cost controls for a custom Claude Approvals classifier**

A custom classifier (`repo/<name>`) in Claude Approvals has four cost controls. You can cap one run with `budget` in its `def.yml`, cap the month with a spend limit for classifier runs, pick a lower-cost model, or start fewer runs. They matter because each run of a custom classifier is billed by tokens to your organization's usage credits. Claude Approvals is in public beta for organizations on Team and Enterprise plans.